Halfway through porting a CloudFormation template into custom provisioning code, a developer at a ski-resort booking service can't tell which values to edit. She plans to guess and let the Console's test catch mistakes.

That test won't catch them. In customer-owned storage on Amazon S3, part of Enterprise Frontier Safeguards (EFS, in beta) on Claude Platform, **Test setup** doesn't read any role's permissions or trust policy. With **Your own tooling**, she has to compare every IAM role with the template herself.

Two edits apply to each copied role:

- **Trust policy:** set the external ID to the value that the **Your own tooling** option shows in the **Connect storage** dialog, and change nothing else.
- **Permissions:** replace the template's references with her own values, including the region and the KMS key's ARN.